"My key works, but the web interface won't let me delete last week's uploads," reports a junior developer on an appliance-repair assistant. His API calls succeed, yet in the Claude Console he also can't start a session for the team's agent.

His role in this Claude Platform workspace is Workspace Limited Developer. Like a Workspace Developer, it can create and manage API keys and use the API. In the Console's interface, however, it cannot:

- download or delete files on the Files page
- open or start sessions, open memory stores, or manage deployments for Claude Managed Agents

These limits cover the Console only and don't apply to the API. They are not a security control. If he needs those Console actions, a Workspace Admin, who manages the workspace's members, is the person to ask about the Workspace Developer role.